The `rivet-sdk` skill, the Zoom Rivet reference in the partner-built Zoom plugin for Claude, chains to four other skills. It points to `oauth` for OAuth architecture and grant selection, to `rest-api` for API endpoint semantics and request payload details, to `team-chat` for Team Chat app cards, command and bot UX, and to `video-sdk` for Video SDK API-specific behavior and BYOS context. For operations it keeps its own `RUNBOOK.md`, a 5-minute preflight and debugging checklist.